**I'm turning a plain script into an agent with Managed Agents. Where does the fast setting go now?**

It moves onto the agent's model object. In Managed Agents, you enable fast mode (faster output at premium pricing) by setting `speed: "fast"` there. In your script, which calls the Messages API, the same setting sits on the request itself, as in this Python SDK example:

```python
client = anthropic.Anthropic()

response = client.messages.create(
    model="claude-opus-5-5",
    max_tokens=1024,
    speed="fast",
    messages=[{"role": "user", "content": "Summarize this changelog"}],
)
```

Microsoft Foundry is the exception for Messages API calls: you leave `speed` out and call a deployment of a model whose ID ends in `-fast`. Confirm your model before migrating, because Managed Agents lists fast mode for fewer models than the Messages API does. On the Claude API, Claude Opus 5.5 is available for both.